There are two ways to start a session in a `limited` environment for a Claude Managed Agents (beta) agent that declares the GitHub MCP server or another MCP server. One is to add the server's host to `allowed_hosts` (`allowedHosts` in Java and PHP, `AllowedHosts` in C# and Go). The other turns the host check off: in the environment's networking, set `allow_mcp_servers` to `true`, spelled `allowMcpServers` in Java, `allowMCPServers` in PHP, `AllowMcpServers` in C# and `AllowMCPServers` in Go. With neither in place, creating the session returns a 400 error.